SEP-2596 (created 2026-04-17), the Model Context Protocol (MCP) feature lifecycle policy, starts a feature's twelve-month deprecation window at the release of the specification revision in which the deprecation takes effect. The date of the deprecation SEP does not start the count. The stated reason is observability: the revision release is the same clock that SDK authors and implementers already track for the revision itself.